A sales operations specialist asks Claude Desktop to pull records through the company's CRM connector, and the call is refused. Earlier that morning, the team that runs the connector's server redeployed it.

In third-party (3P) deployments, Claude Desktop v18.19841.1 (2026-12-01) changed connector calls: the app refuses a call to a tool that the connector's server didn't list when it last connected. The remedy depends on what the reconnect brought. If the tools came back renamed, he starts a new session. If fewer tools came back, he waits until the server or gateway lists them all again, and then quits and reopens Claude.

Asking the server team whether the redeploy renamed tools or dropped some tells him which step applies.